Dmitri handles IT for an architecture firm. Some architects use Macs, the accounting staff use Windows PCs, and a few people edit presentations in a browser. A partner has asked whether everyone could get Claude's help with slides, and Dmitri needs to know which subscriptions and machines qualify.

Claude for PowerPoint is generally available on four plans: Pro, Max, Team, and Enterprise. It runs on the web, Windows, and Mac, which covers all three ways the firm's staff work. Anthropic's changelog attaches a condition to this availability: it applies in supported versions of PowerPoint.

That gives Dmitri two things to check. Each person needs to be on a Pro, Max, Team, or Enterprise plan, and the PowerPoint that each person uses on the web, Windows, or Mac must be a supported version.